# Exercise: triage a list of Safety Notices

A Safety Notice is a message that Anthropic sends about one or more of your Safety Cases (flagged activity awaiting your response) or about your organization overall. You read notices with `GET /v1/compliance/review/notices` in the Safety Cases API, a beta part of the Compliance API.

**Situation.** The first page of a poll holds three notices, the second holds none, and both pages have `next_page` set.

| Notice | `kind.type` | `respond_by` |
| --- | --- | --- |
| A | `response_requested` | `2026-11-30T18:42:07Z` |
| B | `question` | `null` |
| C | a value your code has never seen | `null` |

**1. Is the poll over after the empty page?** No. Send `next_page` as `page` again, and stop only when it comes back `null`. Short and empty pages can occur mid-list, for Safety Cases as well as notices.

**2. How is A answered, and by when?** Respond to the Safety Case named in `case_ids` before `2026-11-30T18:42:07Z`.

**3. A teammate wrote a valid response file 20 minutes ago. Does A still need action?** Check `message`. A sample notice of this kind reads: "Anthropic has found no valid response to the Case in case_ids. Review the Case and write your response file before the time in respond_by. If you wrote a valid response file in the last hour, ignore this notice." With that wording, A can be ignored.

**4. Where does the answer to B go?** To your Anthropic account team. The `null` in `respond_by` means that this notice has no deadline.

**5. Is C an error?** No. The documented kinds are `response_requested`, `warning` and `question`, but Anthropic can add others, so accept it.